**Whiteboard question: explain both branches of a manual Claude tool loop**

An interviewer shows a candidate this Python function for the Claude Messages API and asks what each branch is responsible for. `execute_tools` stands for application code that runs the requested tools.

```python
def complete_tool_workflow(client, user_query, tools):
    messages = [{"role": "user", "content": user_query}]

    while True:
        response = client.messages.create(
            model="claude-opus-5-6",
            max_tokens=1024,
            messages=messages,
            tools=tools,
        )

        if response.stop_reason == "tool_use":
            tool_results = execute_tools(response.content)
            messages.append({"role": "assistant", "content": response.content})
            messages.append({"role": "user", "content": tool_results})
        else:
            return response
```

**A strong answer on the `if` branch.** The conversation starts as a single user message. When `stop_reason`, the field that gives the cause of the stop, equals `tool_use`, Claude is calling a tool. The function runs it and extends the history by two entries before calling the API again. Claude's own `response.content` goes in first under `assistant`. The tool output goes in second under `user`, which is the role that carries tool results, directly behind the turn that asked for them.

**A strong answer on the `else` branch.** The function returns on every other stop reason, and the caller has to inspect which one it received. An `end_turn` response can be used as it is. A `max_tokens` response is truncated. A `refusal` means Claude declined; the caller reads `stop_details` and retries on a fallback model, and that retry may be performed either server-side or in the client.

**The limits a candidate should raise unprompted.** The function does not support async tools, because it can return while a call is still running. Requests that enable Resumable Messages (beta) follow that feature's steps for `tool_use`, `max_tokens` and `refusal` in place of this pattern.